A recruiter at a staffing agency asks Devan, who looks after the agency's software, to approve an add-on that checks candidate email lists before messages go out. Devan has one question first: what comes with it, and which outside address does it connect to?

The add-on is AgentsVerify, a plugin in the Claude marketplace, and its listing answers him under the heading "What's included." One item appears there, labeled as a connector. Its name is written Agentsverify, with a lowercase v, and it connects to api.agentsverify.dev. Devan can record that address in his review, together with the purpose that the listing gives for AgentsVerify: verifying email lists before outreach to reduce bounces and keep more valid contacts, including on catch-all domains. The listing is at https://claude.com/marketplace/plugins/agentsverify.